**Which chart address belongs in the pipeline variables**

A ski resort lets staff ask Claude about lift maintenance through a Claude Enterprise MCP tunnel. The developer wiring up its deployment pipeline needs one variable that says where the tunnel's Kubernetes package comes from, and one that says exactly which build to use.

The package is a Helm chart, published at `oci://us-docker.pkg.dev/anthropic-public-registry/charts/tunnel`. Commands refer to it by two values together, a version and a digest:

```text
oci://us-docker.pkg.dev/anthropic-public-registry/charts/tunnel:<chart-version>@<chart-digest>
```

The same pinned form goes into `helm upgrade`, for a Helm install, and into `helm template`, for an install deployed with `kubectl apply` or Kustomize. Fill the placeholders with the version and digest that you recorded or verified. If the digest has been lost, the Helm upgrade options cover that case. A new release goes through the Upgrade to a new release procedure first, which verifies it.